Building a row 10 placeholder, the stand-in for a missing activity in the Compliance API's daily Security posture check, starts from the entry in the endpoint response. Mark the record as having no activity. Every run that shows the attestation refreshes the placeholder's `status` and `state`. When you look up the control in the decision table, the placeholder counts as an `attested` activity at the entry's `attested_at`, with a value that pairs with its `status`, if any value does.